The Drosophila neurobiologist is the well-constrained example in the Parameter Fixation Strategy skill, part of Anthropic's bio-research plugin. One parameter is fixed, the *Drosophila* nervous system, while the specific questions and methods float, meaning they remain free to change. The skill says this works because the scientist has deep expertise in the system and many tools are available, and that it enables pursuing the most impactful questions as the field evolves.